**One assistant for flights, forecasts and calendars**

Planning a single trip has Hannah's customers switching among three browser tabs: one for fares, one for the forecast, and one for their schedule. She wants her startup's AI planner to cover all three and assumes her team must write one giant integration.

The Model Context Protocol (MCP) offers another arrangement. An MCP server is a program that exposes specific capabilities to AI applications through a standardized interface, and several servers can work together in one application, which combines their specialties behind a unified interface.

A travel planner could connect three:

- a Travel Server for flights, hotels and itineraries
- a Weather Server for climate data and forecasts
- a Calendar/Email Server for schedules and communications

Each server stays focused on its own domain. Hannah's application connects to all three and exposes their tools to the model, so a customer plans the whole trip in one place.